Developers who expect to paste the server API key into the web console of a self-hosted Claude Managed Agents server will find that the console refuses it. Authentication goes through the identity provider instead, and it depends on a one-time setup by an administrator. A notice that logging in isn't set up on this server tells you that this step is missing. On a server where it is done, the button to click is **Continue with SSO**.